**My local estimate adds up the text of every message in the array, and it comes out higher than the usage Claude reports. I've got dozens of old `clear_at` reminders in there. Related?**

They would account for a gap like that. For turn-scoped system messages in the Claude Messages API (`clear_at: "next_user_message"`, in beta with the `mid-conversation-system-clear-at-2026-08-21` header), token counting follows what renders, meaning what the model actually receives. Once a later user message exists, the reminder is cleared: it stays in `messages` but adds no input tokens to the response's usage or to a token count.

Leave cleared reminders out of your estimate and count only those after the last user message. Keep sending the cleared ones verbatim, because they are still part of the history.